Rules that must survive new field values in Security posture activities depend on two habits. One is to retain unfamiliar Compliance API Activity Feed activities in your SIEM (security information and event management) system: an acceptance may be recorded under an `action` that did not exist when the rule was written, and `control` or `status` may likewise hold unlisted values. The other concerns automatic changes. Leave the value of `actor.service` out of that decision and test `actor.type`.